A PHP console that logs Claude's tool use may want to print a tool's input live, while the stream is still open. The loop over a `createStream` result looks for events whose delta, the partial piece an event carries, is an `InputJSONDelta`. The Anthropic PHP SDK exposes the incoming input on that delta under a name whose last four letters are uppercase: `partialJSON`.

```php
// inside foreach ($stream as $event), when $event->delta is an InputJSONDelta
echo $event->delta->partialJSON;
```

Streams from `->beta->messages` use the `Beta`-prefixed classes in `Anthropic\Beta\Messages` instead.